**Q: An old tutorial has me putting `allowed_tools` inside my MCP server entry for Claude. Still the recommended way?**

That pattern belongs to `mcp-client-2025-04-04`, a deprecated version of the beta MCP connector, which links the Messages API to remote Model Context Protocol (MCP) servers. Migrating takes two edits: change the beta header to `mcp-client-2025-11-20`, and move tool configuration out of the server definition into an MCPToolset object in the `tools` array. An allowlist of `tool1` and `tool2` on a server named `example-mcp` becomes:

```json
{
  "tools": [
    {
      "type": "mcp_toolset",
      "mcp_server_name": "example-mcp",
      "default_config": {"enabled": false},
      "configs": {
        "tool1": {"enabled": true},
        "tool2": {"enabled": true}
      }
    }
  ]
}
```

The server itself stays in `mcp_servers`, minus `tool_configuration`. MCPToolset objects support allowlisting, denylisting, and per-tool configuration.